Owen maintains the webinar signup form for a trade association. One member keeps resubmitting the form, and the fourth attempt of the day fails even though the account's overall traffic is low.

Low traffic doesn't help here, because Zoom has per-user daily limits that are separate from account-level rate limits. The rate limiting guide in the Zoom plugin, part of Anthropic's knowledge-work-plugins repository, lists three of them. Meeting or webinar create and update operations are limited to 100/day per user. Registrant additions are limited to 3/day per registrant. Registrant status updates are limited to 10/day per registrant.

All three reset at 00:00 UTC. The member's failed attempt fits the limit of 3 additions per day per registrant, so Owen can have the form avoid sending repeat additions and can retry after midnight UTC rather than local midnight.